**Q: Can I bring up a Claude Enterprise MCP tunnel on Docker Compose with zero servers and add them later? I'd also like to call the first one `HR_Wiki`.**

No on both counts. The tunnel stack needs at least one route, meaning a name paired with a server's internal URL. Route names allow only lowercase letters, digits and hyphens, so `HR_Wiki` has to become something like `hr-wiki`.

Every route is listed twice. The proxy config maps the name to its URL, and the tunnel client config lists the name alone:

```yaml
# config/mcp-proxy.yaml
routes:
  hr-wiki: http://10.0.12.7:9000
```

```yaml
# config/tunnel-client.yaml
servers:
  - name: hr-wiki
```

Repeat both entries for each additional server.